For demanding reasoning or long-horizon agentic work on Claude Platform, Anthropic built a pair of models released on November 9, 2026. A developer selects them with the IDs `claude-fable-5-2` (Claude Fable 5.2) and `claude-mythos-5-2` (Claude Mythos 5.2). Output costs $40 USD per million tokens (MTok) on either one, and input costs $8 USD per MTok. One million input tokens plus one million output tokens therefore comes to $48 USD at these rates, whichever of the two models handles them.